A homework-help site retries refused requests on another Claude model and can't get the credit token from the refusal to redeem. The team has been guessing at causes and redeploying after each guess. They want the API to say which check is failing.

Fallback credit, the beta feature (header `fallback-credit-2026-07-01`) that avoids paying to cache a conversation twice on such a retry, offers a way to ask. In a test, send the token with this setting:

```text
mode: "best_effort"
```

Then read `reason` in the response. When `usage.fallback_credit.status` is `not_applied`, `reason` names the check that failed, and a corrected retry can often still redeem within 5 minutes.

The test request is billed, so the team should count it as a paid call. If they pass the token as an object, the request needs the `fallback-credit-2026-07-01` beta.